**A `head -100` preview where a full read was expected**

An author watching Claude use an Agent Skill may see it run `head -100` on a supporting file instead of reading the whole thing. Claude might do this when the file was referenced from another referenced file, for example when `SKILL.md` points to `advanced.md` and `advanced.md` points onward to `details.md`. A partial read of `details.md` leaves Claude working with incomplete information. The structure that invites this behavior is known as deeply nested references, and Skill authors should avoid it.